A front-end developer at a translation agency is building a dashboard with one row per region for a project that uses Claude on Google Cloud's Agent Platform. He had planned a simple on/off light for each row and asks whether two states will do.

Two are too few. In the Claude API's beta Google-managed project Data Controls API, each control reports a status per region. The customer-managed encryption key (CMEK) control uses `BetaGoogleManagedProjectCMEKRegionStatus`, and the customer-owned storage control uses `BetaGoogleManagedProjectStorageRegionStatus`. Each type has five variants, which include not configured, pending and active. For CMEK, those three are `BetaGoogleManagedProjectCMEKRegionNotConfigured`, `BetaGoogleManagedProjectCMEKRegionPending` and `BetaGoogleManagedProjectCMEKRegionActive`; the storage names follow the same pattern, as in `BetaGoogleManagedProjectStorageRegionPending`.

He gives every region two status cells, one for the key and one for the bucket, and makes room for five variants in each.